A freelance web developer has heard that her coding assistant can now be extended with ready-made bundles, and she wonders whether she needs special access and when this became possible. Anthropic announced on October 9, 2025 that Claude Code supports plugins. A plugin is a custom collection of slash commands, agents, MCP servers (connections made through the Model Context Protocol), and hooks, and the whole collection installs with a single command. She needs no invitation, because plugins launched in public beta for all Claude Code users. To try one, she opens Claude Code and runs:

```
/plugin
```